**What happens when I answer "no" in the Claude Tag course checklist?**

You get two things: one suggestion to try, and a pointer to the course lesson that covers that habit. This applies to every "no" in the team-habits checklist, which belongs to the habit-review lesson of Claude Academy's "Introduction to Claude Tag" course.

The checklist asks, row by row, what you and your team already do with Claude in one channel. If three rows come back "no", you see three things to try, each with its lesson, so you know which parts of the course to revisit. Leaving habits unticked is acceptable, as the course says it is fine not to have gotten to everything.